**Q: A teammate says that a catch-all `to_json` tool gives junk output and that we have to maintain full schemas for everything we extract with Claude on Amazon Bedrock. True?**

That overstates it. A `to_json` tool is a single generic tool whose schema accepts any object, with the desired fields described in the prompt. The Claude Academy course "Claude with Amazon Bedrock" presents it as a way to remove the pain of constantly writing and managing large JSON schemas, and it still yields high-quality JSON with much less setup work.

Your teammate is right on one point: the results are not quite as good as those of a dedicated schema. Dedicated schemas remain the choice for critical production tasks, complex nested structures, and cases that need the highest possible accuracy.